Someone looking through the Claude Marketplace on claude.com for a way to follow a brand's presence in AI search will find a plugin with the tagline "Track AI search visibility". That plugin is Notra. It can be added to Claude through the "Add to Claude" link on its marketplace page.